At a community radio station, song requests arrive by text message and through the website, and Claude Haiku 3.5 tidies both into a playlist queue. A volunteer built the text path on the Claude API, while another built the web path on Google Cloud. After February 19, 2026, texts stopped reaching the queue, yet web requests flowed as usual.

The split came from how the model was retired. On that date Anthropic retired Claude Haiku 3.5 (`claude-3-5-haiku-20241022`), and requests to it on the Claude API began returning an error. The model remained available on Amazon Bedrock and Google Cloud, which explains why the web path kept working with the same model. The recommended upgrade was Claude Haiku 4.5, so the repair for the text path was to replace the retired model with Claude Haiku 4.5.